**Q: Filling in a compatibility table: which Claude models and platforms allow `thinking.type: "enabled"` with `budget_tokens`?**

That setting is extended thinking, a legacy Messages API feature, and the model list depends on the platform:

- **Claude API:** available on Claude Mythos Preview, Claude Opus 4.5 and Claude Haiku 4.5; deprecated on Claude Opus 4.6 and Claude Sonnet 4.6.
- **Amazon Bedrock and Microsoft Foundry (hosted on Azure):** available on Claude Haiku 4.5.
- **Amazon Bedrock (bedrock-runtime), Claude Platform on AWS, Claude Models on Google Cloud (Anthropic managed or Google managed) and Microsoft Foundry (hosted on Anthropic):** available on Claude Opus 4.5 and Claude Haiku 4.5; deprecated on Claude Opus 4.6 and Claude Sonnet 4.6.

Claude 4.7 and later models reject it with a 400 error.